A developer runs a market-research service whose lead agent already hands jobs to three specialist helpers. She switches on large background jobs and is surprised that the specialists take no part in them.

In Claude Managed Agents (beta, header `managed-agents-2026-04-01`), these are two separate mechanisms. The roster, `subagents.predefined_agents`, lists the agents that the lead agent delegates to directly. A dynamic workflow is a program the agent writes to run many agents in phases, and the server carries it out in the background as a workflow run. A run doesn't use the roster. It uses the agents listed in `workflows.predefined_agents` and agents that the workflow defines itself.

To have the specialists work inside runs, she lists them in `workflows.predefined_agents` in the `multiagent_20261001` block as well. An agent can run dynamic workflows with or without a roster and an advisor. Amazon Bedrock doesn't offer this type.